**Sources of a Compliance API `rate_limit_error`**

A 429 `rate_limit_error` from the Claude Compliance API does not always mean that the shared limit of 600 requests per minute ran out. Four other limits can produce it:

- The second request budget on the remote session endpoints, which cover sessions that run in the cloud.
- The remote session list's lower limit for requests with `order_by=updated_at`.
- The Security posture endpoint's own lower limit.
- A separate delete budget for the parent organization, which a project or file delete in the new projects experience can exhaust.